**An acknowledged answer that does not restart an MCP task**

A client can receive a `JSONRPCResultResponse` for its answers and find the task still in `input_required`. This happens when the data was well-formed but omitted something required, as below, where the requested `input` value is absent. The server confirms receipt without resuming, then asks again on the next `tasks/result`. The acknowledged call is `tasks/input_response`, from the persistent (Tasks) workflow of Model Context Protocol SEP-2322, Multi Round-Trip Requests, created 2026-02-03 and retained as a Final historical record.

```json
{
  "jsonrpc": "2.0",
  "id": 4,
  "method": "tasks/input_response",
  "params": {
    "inputResponses": {
      "echo_input": {
        "action": "accept",
        "content": {
          "not_requested_parameter": "Information the server did not request."
        }
      }
    },
    "_meta": {
      "io.modelcontextprotocol/related-task": {
        "taskId": "echo_dc792e24-01b5-4c0a-abcb-0559848ca3c5"
      }
    }
  }
}
```